Devraj is preparing tests for a tool server that sits on top of an accounting product's large API. The vendor's reference is long, and a few endpoints are described vaguely.

His starting point is step 1, Documentation Inspection, of the evaluation process in the mcp-builder skill's MCP Server Evaluation Guide, published in Anthropic's anthropics/skills repository. The step is to read the target API's documentation to understand its available endpoints and functionality. Where there is ambiguity, as with Devraj's vague endpoints, the guide says to fetch additional information from the web. It also says to parallelize this step as much as possible, splitting the reading among subagents, which are helper agents that each take part of the work. Each subagent should only examine documentation from the file system or the web.